**A prompt vanished during a session switch**

If you submitted a prompt or a `!` shell command at the moment your Claude Code session was moving to the background, it was either stopped or never sent. The same happens to a prompt that was still waiting on hooks when the move took place. You don't need to retype it: select the session in agent view (`claude agents`, research preview), open it, and recall the text at the prompt with the up arrow, `↑`.